**If a gap was rated 🔴 upstream, the memo from regulatory-legal's `/policy-redraft` keeps that rating, doesn't it?**

It does. The `/policy-redraft` skill in Anthropic's claude-for-legal repository applies a severity floor: when the upstream gap is rated 🔴 or 🟠, the Bottom line section of the Policy Redraft Memo carries that same severity. The memo is the document the skill outputs, and its Bottom line summarizes the gap, the redraft and what needs review.

The skill states its reason this way: "Silent demotion is a contradiction a reviewing lawyer cannot see." For the rule itself, it points to the `## Cross-skill severity floor` section of the regulatory-legal plugin's CLAUDE.md.